Creating, updating, and deleting Zoom meetings each have a matching tool name in one Claude connector: `meeting_create`, `meeting_update`, and `meeting_delete`. A fourth meeting management tool, `in_meeting_control`, appears in the same tool list. The connector that provides these four is Zoom for Claude, which the Claude marketplace presents as a way to search, recap, and act on Zoom meetings.